A high school history teacher works on a Mac and builds most lessons as slide decks. She already uses Claude to think through lesson content and wonders whether it can work in her slide program directly.

The Claude marketplace lists an extension called PowerPoint (By Anthropic) that fits her setup. Its listing sums it up as "Control Microsoft PowerPoint with AppleScript automation." The extension allows Claude to interact with Microsoft PowerPoint on macOS, and it covers three kinds of work: presentation creation, slide management and content editing. For the teacher, that means Claude can start a new deck, add or remove slides, and edit what appears on them. She gets the extension through the "Add to Claude" link on its listing. The stated platform is macOS, which matches her computer.